Four pieces get refined when a team hillclimbs an agent against its evals: the system prompt, skills capturing how the work is done, tools for reaching company systems, and the knowledge the agent relies on. Anthropic's forward deployed engineers first assemble them earlier, basing the initial agent spec on the standard operating procedure and the Agent Requirement Document. The result, in Step 06 of their playbook, is called the "day zero" prototype.